Postiz, the social media automation plugin for Claude Code, supports two styles of work: simple single-post workflows and advanced JSON-based campaigns. The advanced campaigns come with custom delays, draft mode, URL shortening, tags and batch operations. According to the plugin's own listing in the claude.com marketplace, this support makes it "well-suited for automated social media management at scale".